Some organizations using single sign-on with Claude need more control than basic Just-in-Time (JIT) provisioning, which gives the User role by default. They may want Identity Provider group membership to set roles or seat tiers, want users both provisioned and deprovisioned automatically through SCIM directory sync, or need to decide who lands in a Team/Enterprise organization and who lands in a Claude Console organization under a shared parent. These cases call for additional provisioning configuration such as group mappings, explained in the guide "Set up JIT or SCIM provisioning."